**Code execution tool and the prompt cache**

The code execution tool, a server tool on the Claude API, has a container, and the state of that container is independent of the prompt cache. Prompt caching covers the request prefix, ordered as `tools`, `system` and `messages`. Container state is a separate matter from that prefix cache, so the two can be reasoned about individually when designing an application that both runs code through Claude and sets `cache_control` breakpoints.